Getting other people's feedback on something built in Claude is the job of a marketplace plugin called dot. The plugin can be found on claude.com in the Claude marketplace, where its page sits at https://claude.com/marketplace/plugins/leaveadot and carries the slug "leaveadot". The pitch on that page is summed up in two short lines: "Build something in Claude. Get feedback in seconds." The scope it claims is broad, covering anything a user builds in Claude.